A chat interface that shows Claude's answer as it arrives needs a streaming request. On Claude Models on Google Cloud (Google managed), the offering that Google operates in Agent Platform, streaming has its own URL ending. Regular, non-streaming calls are sent to an Agent Platform endpoint URL whose last part is `:rawPredict`. For a streamed response, the last part becomes `:streamRawPredict`.